`stream`, `speed` and `fallbacks` are Messages API parameters that are off limits inside a message batch, the bundle of requests that the Claude API's Message Batches API processes asynchronously. A batched request can't set any of the three. `max_tokens` is different: the parameter itself is usable, for instance `max_tokens=16000`, and only the value `0` is ruled out. These restrictions apply to the parameters of each request placed in the batch.